A developer who wants cached prompt content on the Claude API to use a one-hour duration has no beta header to add for it. Anthropic dropped the header requirement on August 13, 2025, so older code that sends a beta header for this purpose no longer needs to. The feature in question is prompt caching's 1-hour cache duration.